**The upgrade that closes off rollback to 0.16.0**

Rolling self-hosted Claude Managed Agents back to release 0.16.0 or an older one needs GKE 1.35, and GKE offers no way back to 1.35 once the cluster has been upgraded. This matters when a cluster below 1.36.3-gke.1767000 is raised to that patch, or a newer 1.36 version, so that both Agent Sandbox APIs (`v1alpha1` and `v1beta1`) are served. That cluster upgrade is the first step of the move to `v1beta1`.